**Code Review check run and REVIEW.md**

The check run of Code Review, the Claude Code feature that reviews pull requests, was improved in version 2.1.285 (September 29, 2026). It began reporting when a repository's REVIEW.md file wasn't applied. Two example situations were given for this notice: a very large pull request, and a REVIEW.md that is a symbolic link.